The Anthropic webinar "Secure the Advantage: A CISO's Guide to Agentic AI" lists "The governance primitives that matter" among the things viewers will learn. The primitives it identifies for agentic AI are scoped permissions, egress control, telemetry routing and admin-paced rollout. On these controls, the session covers what good looks like in practice and the questions that security leaders should ask their vendors.